# What comes back after pressing a button

An agent that books parcel pickups must press "Confirm" on a courier's website. Its developer has drafted a small JSON object saying the press worked, and wonders which result type to wrap it in.

None is needed. With the browser toolset for Claude's browser use tool (beta in the Anthropic Python and TypeScript SDKs), the `left_click` method of a custom driver returns nothing: `None` in Python, `Promise<void>` in TypeScript. Claude then reads "Clicked." as the result. The method's input, a `BetaBrowserLeftClickInput`, carries `target` and `tab_id`, which the driver forwards to `backend`, its own wrapper around a browser automation library.

```python
def left_click(
    self, context: BetaToolsetCallContext, input: BetaBrowserLeftClickInput
) -> None:
    self.backend.click(input.target, input.tab_id)
```

The TypeScript body is `await this.backend.click(input.target, input.tab_id);`.